The `/iq/` prefix in the Zoom Revenue Accelerator API marks deprecated endpoints in the Accounts and Conversations tags. The Zoom plugin's reference for Claude, `revenue-accelerator.md`, labels every `/iq/` endpoint in those two tags "[Deprecated]" and lists a counterpart under `/zra/` that has no such label. Listing conversations shows the pattern:

```
GET /iq/conversations     (deprecated)
GET /zra/conversations
```